Upgrading Claude Code with Homebrew works only when you name the cask that is actually installed, either `claude-code` or `claude-code@latest`. To check before upgrading, filter your installed casks:

```bash
brew list --cask | grep claude-code
```

Whatever name comes back is the cask to upgrade, and no output at all tells you that you have neither one. If you run `brew upgrade --cask claude-code@latest` without having that cask, Homebrew answers with `Error: Cask 'claude-code@latest' is not installed.`